Some organizations want the set of tools that the Claude Code agent can use, its tool surface, to be governed from a central place. The control that serves this purpose is managed MCP, where MCP is the open standard of that name. Platform teams set it up alongside other Claude Code controls such as permissions, sandboxing, hooks and skills.